**Workspace permissions and organization permissions: the line between the roles**

Google Cloud IAM checks each permission of Claude Models on Google Cloud (Anthropic managed) in one of two places: on a workspace or on the Anthropic organization. The three predefined roles follow that division. `roles/claude.viewer` holds the `get` and `list` permissions on workspace resources, `roles/claude.user` adds the remaining workspace permissions, and `roles/claude.admin` adds those checked on the organization.

On the workspace side, a Viewer can look at memory stores, deployments and dreams through `memoryStores.get`, `memoryStores.list`, `deployments.get`, `deployments.list`, `dreams.get` and `dreams.list`. Dreams is a research preview feature that needs requested access. Anything that creates, updates, archives, deletes, runs, pauses, unpauses or cancels one of these resources takes the User or Admin role.

Three permission groups appear only in the Admin role: encryption keys, compliance and usage reports. The restriction extends to their read-only permissions, so neither a Viewer nor a User can call them.

Encryption key permissions manage the organization's key registrations. `POST /v1/organizations/external_keys` needs `externalKeys.create`, and `GET` on the same path needs `externalKeys.list`. On `/v1/organizations/external_keys/{external_key_id}`, the methods `GET`, `POST` and `DELETE` need `externalKeys.get`, `externalKeys.update` and `externalKeys.delete`.

Compliance permissions authorize the Safety Cases API across every workspace in the organization. It has four read routes:

| Route | Permission |
| --- | --- |
| `GET /v1/compliance/review/cases` | `complianceReviewCases.list` |
| `GET /v1/compliance/review/cases/{id}` | `complianceReviewCases.get` |
| `GET /v1/compliance/review/notices` | `complianceReviewNotices.list` |
| `GET /v1/compliance/review/items/{id}` | `complianceReviewItems.get` |

Calls to these four go to Data Access logs, which are off by default.

The usage report group consists of `usageAnalytics.list` and `costAnalytics.list`.